While tidying a Rust codebase, Kenji added `.beta()` to the calls that upload documents and register skills. The calls themselves looked fine, but every helper function that received their results now has a type mismatch.

The Anthropic Rust SDK offers these resources twice. `client.beta().files()` and `client.beta().skills()` have the same method names, parameter types and endpoints as the non-beta `client.files()` and `client.skills()`. The return types differ, since the beta clients return types with a `Beta` prefix.

```rust
client.files().upload(params).await         // FileMetadata
client.beta().files().upload(params).await  // BetaFileMetadata
```

Here `params` is a `FileUploadParams` in both lines. In the same way `Skill` becomes `BetaSkill`, `DeletedFile` becomes `BetaDeletedFile`, and `DeletedSkill` becomes `BetaDeletedSkill`. File `download` is the exception: it returns `ByteStream` on both clients, so Kenji's download helper can stay as it is.